**Blackbaud connector setup for Blackbaud marketplace admins**

The Claude for Blackbaud app in the Blackbaud Marketplace is where a Blackbaud marketplace admin sets up the Blackbaud connector, which gives Claude access to Raiser's Edge NXT fundraising data. The admin follows three steps:

1. Navigate to the Claude for Blackbaud app in the Blackbaud Marketplace.
2. Connect to the organization's Blackbaud environment.
3. Approve scopes for constituent and event data access.